**Q: So here's a strange one. We added a step to our release pipeline that signs every EXE and DLL in the package, and now our Zoom Meeting SDK app for Windows throws Error 105035. Could the signing step be the cause?**

Yes. The Zoom plugin's deployment guide, in Anthropic's knowledge-work-plugins repository, says that re-signing the SDK's protected files or adding a new digital signature to them causes Error 105035 and fatal errors. A step that signs everything would touch those files too. The solution is to skip them in the code signing process during build and deployment. The files to exclude are `CptControl.exe`, `CptHost.exe`, `CptInstall.exe`, `CptService.exe`, `CptShare.dll`, `zzhost.dll`, `zzplugin.dll` and `aomhost64.exe`.